`messages.{i}.content.{j}` opens the message of the 400 `invalid_request_error` that the Claude API returns when a thinking block sent back in a request fails the prefix check. It gives the position of the first failing block. The complete message reads:

```text
messages.{i}.content.{j}: Invalid `signature` in `thinking` block. The block is bound to a different conversation. Remove the block, or set `thinking.block_binding.prefix_mismatch_behavior` to "drop_block".
```

The `block_binding` setting it mentions requires the `thinking-binding-controls-2026-08-01` beta header.